**When the save goes through but the writes can't**

Suppose you deleted an Amazon S3 bucket's IAM roles, then picked that bucket for a workspace and saw the save complete. Anthropic may still be unable to write to it. Two setups in Enterprise Frontier Safeguards (EFS), in beta, allow this: Claude Platform on AWS, and roles with fixed names. In both, no check runs before the save on a bucket whose status is **Draining**, the status of a previously used bucket that no workspace uses now. Get the roles back in place before selecting it.